**Method-name matching in Claude Tag's credential-minting block**

Claude Tag's credential-minting block (**Block requests that mint new credentials** on a federated Google Cloud identity) matches method names on services that it doesn't refuse entirely. It refuses calls that return a credential or signature, such as `generate`, `refresh`, `exchange`, `fetch`, or `acquire` methods ending in `Token`, `Key`, `Secret`, or `Password`. It also refuses signing methods like `signJwt` and `signBlob`, `setIamPolicy` on any resource, and Compute Engine `setMetadata`. Reads such as `getIamPolicy`, `testIamPermissions`, and `tokeninfo` pass, as does Bigtable's `generateConsistencyToken`. This behavior may change.